**Q: Can the proxy in a Claude Enterprise MCP tunnel be restricted to just the network where my MCP servers live? Running on Docker Compose.**

Yes, with `upstream.allowed_ips` in `config/mcp-proxy.yaml`. It's a list of IP ranges, and it protects against server-side request forgery. The reference config ships with a broad value:

```yaml
upstream:
  allowed_ips:
    - 10.0.0.0/8
```

Change it to the narrowest ranges that still cover every server you route to. For example, if your only routes lead to `10.0.12.7` and `10.0.12.8`, list those two addresses:

```yaml
upstream:
  allowed_ips:
    - 10.0.12.7/32
    - 10.0.12.8/32
```